# Decision record: keeping our summarizer under preserved thinking

**Context.** Our coding assistant on the Claude API writes its own summary of older turns and keeps the recent ones (keep-tail compaction). Replacing old turns changes the conversation ahead of the kept `thinking` blocks, which then fail the prefix check. A second, unplanned edit also occurs: our harness rewrites an earlier message on each request.

**Options for compaction.** Keep-tail and background compaction have no append-only client-side form unless we adopt on-demand compaction through the `compact-2026-09-04` beta. A rewrite is optional. With a self-written summary, we can strip the kept turns' thinking or send `prefix_mismatch_behavior: "drop_block"` under `thinking.block_binding`.

**Decision.**

1. Keep the summarizer and send `"drop_block"`. A planned drop after our own summary is an accepted use of the setting.
2. Do not let the setting conceal the per-request rewrite. For that edit it is a stopgap, recorded here, until the fix ships.
3. Run evals on our own workload before relying on `"drop_block"`.

**Monitoring.** For each session we count responses whose `input_transformations` field has a `prefix_binding_mismatch` entry. Our headline number is conversations with a first break, plus the turn where it happened. We reject entries per request as a metric: a stale block fails again on all subsequent requests, so that figure only grows as conversations lengthen.

**Rollout.** Every cause gets its own diff and its own re-measurement. Combining two causes would leave us unable to credit an improvement to either or to revert them independently.